**After our admin set an org default from another model family, the family I normally get disappeared from Claude Code's `/model` picker. I'm on v2.1.197. Was it blocked?**

Not necessarily; your version explains it. In Claude Code v2.1.196 through v2.1.198, the picker lacks a row for your account type's usual model family when the Claude Enterprise organization default belongs to a different family. As of v2.1.199, the `/model` picker keeps a separate row for that usual family next to the Default row, which lets you switch to it for a session. Update to v2.1.199 or later. An organization default isn't a restriction, though a model your organization has restricted stays hidden from the picker.